**Q: We watch token spend closely. With the single agent loop kit, I assume that after the baseline I approve the first change and then get asked separately about each eval run it needs. Is that how it works?**

No, those approvals are combined. In the single agent loop kit (GitHub repository anthropics/single-agent-loop-kit), the check-in after the baseline recommends a first change and includes the token estimate for each eval run that change needs. The stated purpose is that one answer from you covers both the change and those runs. You see the expected token use before agreeing. By this stage estimates come from the baseline run itself, which covers every task and is far closer than the two-task probe that preceded it:

```bash
estimate.py <flow dir> baseline --reps <r>
```